**Stuck after changing models in our chatbot backend. We pointed it at Claude Sonnet 5.6, something isn't right, and I can't tell whether it's our code. Is this worth bothering Anthropic about, or is support only for outages?**

It's a valid reason to get in touch. Anthropic invites developers to contact support about any issue they encounter while migrating from a previous Claude version to one of the latest models, so the problem doesn't have to be an outage. You can also keep investigating on your own: the Claude Sonnet 5.6 migration guide covers your target model, the API overview gives detailed specifications for the Claude API, and the Claude Platform release notes list API updates.